**Why multi-node MCP servers could not resume sessions**

A Model Context Protocol (MCP) server spread across several nodes could not honor a client's attempt to resume a session when built on the reference TypeScript SDK, as of March 2026. No public API in that SDK rebuilt a session on another node. An issue filed that month, typescript-sdk#1658, described the underlying design: session state lived in private instance fields, with no way to load it back from external storage, inside the class `StreamableHTTPServerTransport`. The limitation is recorded in SEP-2567, created 2026-03-11.